**Q: Picked a new organization during EFS setup, clicked Finish without terms, and it isn't anywhere. Bug?**

That's expected on Claude Platform. When you pick a new organization during Enterprise Frontier Safeguards (EFS, in beta) setup, the Verification Portal usually creates it as you accept the terms. You declined them, and neither **Finish without terms** nor its fallback, **Cancel**, creates a new organization. Both do keep the use that you marked. The terms can still be accepted later, but don't treat that lightly: your company can't undo the acceptance itself, so learn what getting access changes for your linked organizations first. The same terms also cover Enterprise Data Controls.